People in chat apps often split one request over several quick messages. A bridge to Claude Managed Agents can forward each as it arrives to the same session, having opened the event stream beforehand. In TypeScript, with `openStream` and `sendMessage` as app-defined helpers:

```ts
const stream = await openStream(sessionId); // open before sending
await sendMessage(sessionId, "Summarize the README");
await sendMessage(sessionId, "Actually also check the CONTRIBUTING guide");
await sendMessage(sessionId, "And compare the two");
```

All three are handled in sequence, and the response covers them together as one coherent turn. The server-side behavior that allows this is message queuing.